`Anthropic::AWSClient` is the Ruby SDK client for Claude Platform on AWS, installed with `gem install anthropic aws-sdk-core`. It accepts the region and workspace ID as keyword arguments, or takes them from `AWS_REGION` and `ANTHROPIC_AWS_WORKSPACE_ID` when none are passed. The letters `AWS` must be capitals, since `AwsClient` raises a `NameError`.

```ruby
client = Anthropic::AWSClient.new(aws_region: "...", workspace_id: "...")

# with both values in the environment
client = Anthropic::AWSClient.new
```